**Named profiles and saved sessions on an SSH host**

Picking up a session that is saved on the remote host, and working with a named profile, are two options for SSH remote sessions in Claude Desktop on third-party (3P). In these sessions, available from Claude Desktop 1.40609.0, the Claude Code engine runs on the host and sends model requests from there while the user watches from the device. Both options are for deployments that use Amazon Bedrock.